Deleting a chat in unified Claude, or having a shorter retention period, doesn't shorten the 28 days for which Anthropic holds a routing request, its account and tool details, and its answer; in some cases, such as a legal hold, they are held longer. Each request has a Claude model read at most 2,000 characters of the opening message along with the types of attached files. When the opener is only a greeting or plain chat, the process repeats on the following message, as far as the third. These requests come from Auto, the beta model router for Enterprise plan organizations.